**The `betas`, `mcp_servers`, `tools` and `messages` arguments in a Python MCP addition**

`betas`, `mcp_servers`, `tools` and `messages` each have one job when Anthropic's Python SDK adds an MCP connector server mid-conversation on `claude-opus-5-6` (beta). `betas` carries the two headers, with only one `mcp-client` version. `mcp_servers` describes the connection, `tools` keeps existing tools such as `get_weather`, and `messages` places the system message with the `mcp_toolset` after the user turn.

```python
client = anthropic.Anthropic()

response = client.beta.messages.create(
    model="claude-opus-5-6",
    max_tokens=1024,
    betas=["inline-tools-2026-09-15", "mcp-client-2026-09-15"],
    mcp_servers=[
        {
            "type": "url",
            "url": "https://mcp.example.com/calendar",
            "name": "calendar",
            "authorization_token": "YOUR_TOKEN",
        },
    ],
    tools=[
        {
            "name": "get_weather",
            "description": "Get the current weather for a location.",
            "input_schema": {
                "type": "object",
                "properties": {
                    "location": {"type": "string", "description": "City name"},
                },
                "required": ["location"],
            },
        },
    ],
    messages=[
        {"role": "user", "content": "Am I free on Friday afternoon?"},
        {
            "role": "system",
            "content": [
                {
                    "type": "tool_addition",
                    "tool": {
                        "type": "tool_definition",
                        "definition": {
                            "type": "mcp_toolset",
                            "mcp_server_name": "calendar",
                        },
                    },
                },
            ],
        },
    ],
)
```